**`ant beta:worker poll` leaves repositories uncloned**

`ant beta:worker poll`, run as a local experimental worker for a self-hosted Claude Managed Agents server, doesn't clone the repositories that belong to a session. The session isn't stopped by this: it goes ahead without them, and your client receives no error. Keep that in mind when a test involves work in a Git repository, and use this worker for local experiments only.